**Worked example: following a finding through Claude Security**

Claude Security is Anthropic's product for finding and fixing vulnerabilities by scanning code, validating findings and proposing targeted patches, which Anthropic likens to the reasoning of a security researcher. An illustrative scan on Anthropic's cybersecurity solutions page includes these lines:

```
● Scanning 247 files across app/, services/, routes/...
● Filtering by severity ≥ high...
● Found 4 findings in acme-corp/hookrelay

CRITICAL
Path traversal in export file download endpoint
app/routes/exports.py:39 · Path traversal

✓ 12 lower-severity findings filtered out
```

The path traversal finding shows how three of the page's use cases apply.

**Detection.** Anthropic says Claude reads source code as a researcher would, reasoning about reachability and exploitability, and so catches vulnerabilities that static tools often miss. A separate triage pass re-verifies every finding to help reduce false positives. The same capability is offered as the open-source Vulnerability detection agent.

**Triage.** For a finding such as the one at `app/routes/exports.py:39`, Claude reads the surrounding code to confirm exploitability. It deduplicates findings by root cause and ranks them by precondition and impact, so engineers work on real issues first. Raw findings can come from any scanner, and the open-source counterpart is the Triage skill.

**Patching.** Claude traces the finding to its root cause and locates sibling call sites, meaning other places in the code with the same flaw. It then writes a minimal diff with a regression test, and the team reviews both. Anthropic's rationale is that findings now arrive faster than teams can fix them. The open-source version is the Patching skill.